`mentionPatterns` is a list of regular expressions in the Telegram plugin for Claude Code, and a match against any of them triggers the bot in groups where `requireMention: true` is set. It is one of three triggers in such groups; the other two are a structured `@botusername` mention and a reply to one of the bot's messages. The list is set with a JSON array:

```
/telegram:access set mentionPatterns '["^hey claude\\b", "\\bassistant\\b"]'
```